Can a time limit on uploads stand in for a cleanup routine? A developer of a community garden planner asks this while tidying the app, which uploads weekly planting notes for Claude. The plan is to give each upload a one-week lifetime and record it as deleted afterwards.

The Files API supports the first half. In the Anthropic PHP SDK (0.43.0 or later, no beta header), `expiresInSeconds: 604800` on `$client->files->upload()` makes a file expire seven days after upload, and a message that references it after that fails. The second half is an assumption that the feature doesn't back: expiry is not a guaranteed-deletion control. Anyone who intends to lean on expiry for data handling should read File expiration at `https://platform.claude.com/docs/en/build-with-claude/files.md` first, and only then decide how the planner describes or tracks expired notes.